**Decision guide: will Claude's sensitivity label blocking fit your organization?**

Anthropic announced on November 18, 2026 a public beta in which Claude won't read the content of Microsoft 365 files and email that carry Microsoft Purview sensitivity labels an organization has chosen to block, on a best-effort basis. Four questions help an administrator judge it.

**Is your organization eligible?** The beta is for Enterprise plans. As of the announcement it was rolling out gradually, so its absence from your settings may mean it hasn't arrived yet. Some organizations can't use it, including those with HIPAA-ready configurations.

**How do your members reach Microsoft 365 content?** The block works in the Microsoft 365 connector. It also works in Claude for Word, Excel, PowerPoint, and Outlook, provided members sign in with an account in your Claude organization. If you run a third-party platform setup, it has its own settings.

**Who else uses accounts from your Microsoft tenant?** Labels blocked in the connector apply to everyone who uses the connector with an account from that tenant. People who aren't members of your Claude organization are included.

**How well is your content labeled?** Blocking depends on the labels that Microsoft and the document report, which means unlabeled or mislabeled content may still be read. According to Anthropic, the feature supplements your own data protection controls and does not replace them.